Pattern B, search + execute, is the tool design that the `build-mcp-server` skill in the mcp-server-dev plugin recommends for wrapping a large API of dozens to hundreds of endpoints. The skill says listing every operation as a tool floods the context window and degrades model performance. The Model Context Protocol server instead holds the full catalog internally and exposes two tools:

```
search_actions  — Given a natural-language intent, return matching actions
                  with their IDs, descriptions, and parameter schemas.
execute_action  — Run an action by ID with a params object.
```

Claude searches, picks an action and executes it, and the context stays lean.